**Jared Sires on the dissolving technical barrier**

Jared Sires, a former account executive who became a go-to-market product manager at Anthropic, spoke in a June 2026 Anthropic article about how his work had widened. "I feel like with the technical barrier dissolving, I'm almost able to design more products and have senior engineers help me implement to the final stretch," he said. He added, "I'm able to augment and do more things." Sires had never written a line of code before joining Anthropic in 2024.